Anthropic's Admin API covers most of the Amazon S3 setup for customer-owned storage, which is the Enterprise Frontier Safeguards (EFS, beta) feature that keeps Sealed Safety Data in your cloud account. Its requests let you register the bucket, check it, and attach it. That suits teams that script their setup or manage many workspaces. One step stays outside the API: you still have to get the setup file from the Claude Console.